`bashEditDiffEnabled`, the Claude Code setting (v2.1.269 or later) that records which Git files changed while a Bash command ran, treats its two values differently by location. A `true` counts only when it comes from user settings, from JSON passed with `--settings`, or from managed settings. A `true` written in a repository's `.claude/settings.json` or `.claude/settings.local.json` can't turn recording on. A `false` in either of those repository files does turn recording off, unless a file with higher precedence sets `true`.